A developer at a furniture retailer has embedded a support chat in the company's iPhone app. The chat loads and displays fine, but when the web page tries to send a message back to the native code, nothing arrives.

The partner-built Zoom plugin in Anthropic's knowledge-work-plugins repository covers this in its virtual-agent iOS troubleshooting guide, under "Message Handlers Not Triggering." It gives two checks.

The first concerns timing. The `WKUserScript` and the handlers must be registered before the page loads, so the developer should confirm that this setup comes ahead of the page load in the app's code.

The second concerns naming. Each handler name must exactly match the reference used in the injected JavaScript. The developer should put the native handler names beside the names in the injected script and compare them character by character.